**Q: If Claude's review finds a serious bug, does that block my PR? And does a clean review count as an approval?**

Neither, on its own. A review from Code Review, the managed service where Claude reviews GitHub pull requests, doesn't approve your pull request and doesn't block it.

Things can differ when the repository has a Claude Approvals policy file. That policy is able to take a review's result and use it to decide who has to approve the pull request. The same policy can also change which pull requests get an automatic review. So if a review's outcome seems to affect your required approvers, or a pull request didn't get the automatic review you expected, check whether the repository has a Claude Approvals policy file.